**Porting Claude Platform on AWS code from Python. What are `api_key`, `aws_access_key`, `aws_secret_key` and `aws_profile` called in the other SDKs?**

The beta client names its credential options per language:

| SDK | API key | Access key | Secret key | Profile |
| --- | --- | --- | --- | --- |
| TypeScript, PHP | `apiKey` | `awsAccessKey` | `awsSecretAccessKey` | `awsProfile` |
| Go | `APIKey` | `AWSAccessKey` | `AWSSecretAccessKey` | `AWSProfile` |
| Java | `.apiKey()` | `.awsAccessKey()` | `.awsSecretAccessKey()` | `.awsProfile()` |
| C# | `AwsClientOptions.ApiKey` | `AwsClientOptions.AwsAccessKey` | `AwsClientOptions.AwsSecretAccessKey` | `AwsClientOptions.AwsProfile` |
| Rust | `Auth::ApiKey` | `Auth::provider()` | `aws_credential_types::Credentials` | `Auth::Profile` |

Watch the secret key in particular. Python's short form `aws_secret_key` becomes `aws_secret_access_key` in Ruby, and TypeScript, PHP, Go, Java and C# also use the longer "secret access key" wording. Rust differs in shape, pairing `Auth::provider()` with `aws_credential_types::Credentials`.